**Every prefix except `jp`**

Four of the five Amazon Bedrock routing prefixes are available for a small group of Claude models: `global`, `us`, `eu` and `au` work, while `jp` does not. An inference profile ID such as `eu.anthropic.claude-opus-4-6-v1` fits this group, but a `jp.` version of it does not. The three models are Claude Opus 4.6 (`anthropic.claude-opus-4-6-v1`), Claude Opus 5 (`anthropic.claude-opus-5`) and Claude Sonnet 5 (`anthropic.claude-sonnet-5`).